**`commands/*.md` and `skills/*/SKILL.md`**

`commands/*.md` files in anthropics/financial-services plugins define slash commands, which are invoked in this form:

```
/plugin:command-name
```

`skills/*/SKILL.md` files hold detailed knowledge and workflows for specific tasks. The two differ in how they start. A slash command is called with the syntax above, while a skill is invoked automatically when its trigger conditions match.